**Four events that carry `agent_id`**

`ccr_agent_created`, `ccr_agent_slack_binding_created`, `ccr_agent_updated` and `ccr_agent_deleted` are Activity Feed events about a Claude Tag Slack channel or workspace, and each holds its agent ID in `agent_id`. The first two are recorded at setup, the third when a setting changes, and the last on removal. If a request to the Claude Tag API (beta, Claude Enterprise organizations only) returns a channel setup error, both setup events are still recorded, since the request set the channel up first.